A real-estate listing agent pulls photos and property records through tools over a long session. The old results are no longer useful, so the developer plans to blank them out in the stored history.

On Claude models with preserved thinking, such as Claude Sonnet 5.6, clearing already-sent content in client code makes the thinking after it invalid. The Claude API offers context editing for this job. It clears old tool results later in a conversation, including any images inside them.

Using it takes two additions to the request. Send `context_management` with an edit whose type is `clear_tool_uses_20250919`, and send the beta header `context-management-2025-06-27`, because the feature is in beta. The agent's own code leaves the stored messages, photos included, exactly as they were first sent.